Which model should five aging tools at a wedding-planning company move to? The vow helper, seating assistant, vendor emailer, budget explainer and timeline builder were each written in a different year against a different Claude Sonnet version, and none responds on the Claude API now.

Each one names a retired model, meaning requests to it fail. Anthropic recommends `claude-sonnet-5-5` for all five:

- `claude-sonnet-4-20250514`, retired June 15, 2026
- `claude-3-7-sonnet-20250219`, retired February 19, 2026
- `claude-3-5-sonnet-20240620`, retired October 28, 2025
- `claude-3-5-sonnet-20241022`, retired October 28, 2025
- `claude-3-sonnet-20240229`, retired July 21, 2025

One shared setting holding `claude-sonnet-5-5` can replace the five hard-coded IDs, followed by a test of each tool. The dates are those of Anthropic-operated platforms, and partner-operated platforms such as Amazon Bedrock set their own.